An intercepted token stays usable by whoever holds it up to the moment of expiry. That risk applies to the signed JWT that a back end sends to `auth.claude.com` for a Sign in with Claude (beta) app. Have the identity provider give it a brief validity period that doesn't exceed the issuer's maximum lifetime, set to 1 hour by default. The token that this limit governs is the client assertion.